An integration developer is asked to get his company's Crossbeam data into an internal dashboard. He knows there is more than one way to reach the data and does not want to start building on the wrong one.

The `crossbeam-api-guide` skill, part of the Crossbeam Skills plugin in the Claude marketplace, handles this kind of question. Its listing says it routes any "how do I get Crossbeam data into X" question to the right access method. There are four methods that it chooses among: the REST API, Webhooks/Signals, the MCP server and the in-app AI Chat. Once the method is settled, the skill points to the exact docs and scopes. The developer would put his dashboard in place of X, ask the question, and come away with a method and the documentation and scopes that go with it.